The last prospect list that Abdul bought for his courier service was full of closed shops, and he stopped using it after a few emails came back. The lead-finder skill in Anthropic's Small Business plugin includes a verification step aimed at that problem. Before a row goes on the list, Claude is told to confirm that the company still exists and still matches the profile. The check is to see that the website resolves and that the business looks active. The skill explains that directories go stale and businesses close, and that a list with dead companies on it gets abandoned after the third bounce. It describes the check as quick and as the difference between a list that gets worked and one that gets deleted.